A sales trainer is preparing a first session for reps who have just been given a slide-building plugin in Claude. The reps keep asking what they are supposed to type.

The Claude marketplace listing for Plus AI MCP, which creates and edits PowerPoint presentations with Plus AI from Claude, gives three example requests:

- “Use my PowerPoint template to create a presentation on the history of ChatGPT.”
- “Give me three design-forward versions of slide 3.”
- “Update this sales deck based on my call notes with ACME Corp.”

The first builds a presentation on a topic from the user's own template. The second asks for three alternatives of a single slide. The third revises an existing sales deck from call notes, which is closest to the reps' daily work. They need connected Plus AI accounts with eligible access, and creation and editing use Plus AI credits.